**Q: I'm blocked waiting on the EFS matching script, but a colleague says our customers go to Anthropic themselves. Am I waiting for nothing?**

If Anthropic told your platform that your customers apply directly for Enterprise Frontier Safeguards (EFS), then yes, you can stop waiting. In that arrangement you need neither the matching script nor the eligibility list.

You follow the flow for onboarding a customer who applies to Anthropic. It takes the place of the three standard steps: checking eligibility, creating and marking the user profile, and waiting for approval. Confirm that Anthropic really did tell you this, since that's the condition. Otherwise the list and the script, which comes from your Anthropic account team, remain prerequisites.